**What goes wrong if crm-autopilot runs against a HubSpot account I opened yesterday?**

A brand-new HubSpot portal returns zero contacts and zero deals. Anthropic's `crm-autopilot` skill, in the small-business plugin, warns that every resolution step, meaning each attempt to match a contact or deal, then "fails" in a way that reads like a data problem. The skill could start proposing contacts to create and deals to log against, and the owner would end up with a CRM seeded by a logging run instead of by their own setup. To prevent this, Claude is told to check the counts first, which is the skill's Step 3, and to treat an empty portal as a setup question, not a resolution problem.